**Why bother with a pilot just to price a Claude eval? I already have usage history and dataset stats.**

Because estimates built from historical-log surveys or dataset medians are routinely off by 2-4×. They describe something other than the run you're paying for: they miss the mode flags the eval sets, the state of the cache, the number of agentic turns per case, and the retries that happen along the way. A pilot run sends a handful of inputs through the real eval runner, and each result row records a `usage` field. Derive the cost estimate from those `usage` values and from nothing else. Check that the field is present and non-trivial on the pilot rows before computing with it.